**Region binding of Claude Platform on AWS workspaces**

Region binding ties each Claude Platform on AWS workspace to exactly one AWS region. The region is settled at creation: a new workspace takes the region of the endpoint that received the create call. Afterward, only that region's endpoint gives access to it. A workspace created in `us-west-2`, for instance, is reachable solely through the `us-west-2` endpoint. The binding does not pin where model inference runs; the `inference_geo` parameter or a workspace default does that.